Not every Claude customer administers an organization with a key from the Claude Console or Claude Enterprise. On two cloud offerings, the platform's own credentials take the place of an Admin API key, the key type that otherwise manages and reports on an organization. Those offerings are Claude Models on Google Cloud (Anthropic managed) and Claude Platform on AWS.